Marcus builds mobile apps and has both a personal Claude account and a work organization. He ran `claude auth login`, clicked quickly through the browser screens, and saw the terminal print "Login successful." He assumed that Claude Code was now using his company's setup.

That message means he picked another account. His company manages Claude Code from the Enterprise Admin Console, and a sign-in to that organization prints a different line: "Signed in to the organization". A developer who signs in with other credentials doesn't get the console settings in the terminal or in VS Code.

Marcus runs the command again:

```text
claude auth login
```

This time he selects the organization's name in the browser, clicks **Authorize**, and checks the printed text. If the terminal also says that the settings won't apply on this computer, he sends that message to his administrators.